**Surely a lead agent that's allowed to keep going will always find something else to do?**

*I'm estimating speedups on that basis for our Claude Fable 5.1 coding agent.*

That assumption overstates the gain. Even when the harness lets it continue during subagent runs, Claude Fable 5.1 as lead agent still often waits. Seeing it wait doesn't by itself mean your setup is broken. The time savings come from the runs where it does carry on with other work, and the improvement on coding tasks is a lower average time to completion, at similar quality, token usage, and cost. Base your estimate on an average over many runs, since any single run may be one where the lead simply waits for its subagent's result.